Capping effort levels by role, deciding which models people can use, and setting spend limits at the organization, group or individual level are admin controls for Claude Code that come with Anthropic's Enterprise plan. On the access side, single sign-on (SSO) controls who gets in. Four further access controls are additions on Enterprise: IP allowlisting, tenant restrictions for personal accounts, SCIM provisioning and role-based permissions.